**What does "qualified" mean next to ZDR for cache diagnostics? I expected a plain yes or no.**

It means eligible with caveats. ZDR stands for zero data retention, and cache diagnostics, the Claude API feature that compares consecutive requests to explain prompt cache misses, has a ZDR eligibility of "qualified".

With the feature, your prompts and Claude's outputs are not stored. Two qualifications come with that. First, a fingerprint made of cryptographic hashes and token-count estimates is retained briefly, which is what allows the comparison against your next request. Second, restrictions apply to Covered Models. The fingerprint is created only for requests that include the `diagnostics` object.